**I don't have a lawyer at all. Am I right that the corporate-legal `/written-consent` skill tells you where to look for one, even outside the US?**

Yes. Non-lawyers who need an attorney, solicitor, barrister or other authorised legal professional are told by the `/written-consent` skill, in Anthropic's claude-for-legal corporate-legal plugin, to contact their professional regulator for a referral service. In the US that is the state bar. In England & Wales it is the SRA or the Bar Standards Board. For Scotland, Northern Ireland, Ireland, Canada and Australia the skill names the Law Society. Anywhere else, it points to the jurisdiction's equivalent body.